**Three Zoom Contact Center lifecycles compared**

The partner-built Zoom plugin for Claude, kept in the anthropics/knowledge-work-plugins repository on GitHub, helps with planning, building and debugging Zoom integrations. Its contact-center skill includes a reference file, `samples-validation.md`, that records lifecycle and architecture checks. The checks were made against three web samples (zoom/ZCC-Zoom-App-Advanced-Sample, zoom/zcc-javascript-quickstart and zoom/zcc-nextjs-sample) and two native packages (`ios-zccsdk-5.2.0.zip` and `android-zccsdk-5.2.0.zip`). From these, the file lists three lifecycle patterns as confirmed, a lifecycle here meaning the steps an integration takes while working with the SDK.

| Surface | Setup | Main steps | Remaining steps |
|---|---|---|---|
| Contact Center App (Zoom Apps SDK) | Configure capabilities | Query engagement context/status, subscribe to engagement change events | Persist state by `engagementId` |
| Android native | Initialize in `Application.onCreate`, service `init` with `ZoomCCItem` | `fetchUI` presents the channel | `logoff` and `releaseZoomCCService` on cleanup |
| iOS native | Set `ZoomCCInterface.sharedInstance().context`, initialize service with an item | `fetchUI` presents | Forward app lifecycle callbacks to the SDK, use the rejoin handler path for video reconnect |

Android and iOS share a core: both initialize the service with an item, and both present through `fetchUI`. They differ in where setup begins and in how their lists end. The Android pattern closes with two named cleanup calls, whereas the iOS pattern closes with lifecycle forwarding and video reconnection.

The Zoom Apps SDK pattern is organized differently. None of its four steps mentions `fetchUI`. Three of them concern the engagement: reading its context and status, listening for changes to it, and storing state under its identifier.